A UX designer dislikes committing to the first look that comes to mind. Given a written spec, he would rather lay several clearly different treatments next to each other before picking one, and he wants to see how that fits an AI-assisted workflow.

Phase 2 of Anthropic's How We Claude Code workshop, found in `phase-2-planning/` within the anthropics/cwc-workshops repository, does this. It takes the spec from phase 1, which describes a no-account, link-based bill-splitting app, and produces four divergent visual design directions for it. Each direction is rendered as static HTML mockups so that the four can be compared side by side. The mockups are not shipped in the repository. Phase 2 comes as a prompt only, so the designer runs the `PROMPT.MD` file in that folder to reproduce the explorations.